**`claude plugin marketplace remove --scope` and `app.entrypoint` in Claude Code 2.1.152**

`claude plugin marketplace remove` began accepting `--scope user|project|local` in Claude Code 2.1.152, for symmetry with `marketplace add`, `install` and `uninstall`. The same version added `app.entrypoint`, an OpenTelemetry metric attribute that carries the session entrypoint. The attribute is opt-in and is turned on with this environment variable:

```
OTEL_METRICS_INCLUDE_ENTRYPOINT=true
```